More control for the customer, at the cost of more setup, comes from having that customer keep safety data in its own cloud account and review flagged risks, known as Safety Cases, with its own team. The company that built the product on Claude sees those cases and nothing further, and the cases leave out the customer's inputs and outputs. In Anthropic's Enterprise Frontier Safeguards zero data retention (EFS ZDR), this is the "your customer manages" option, under which the customer is the party holding EFS ZDR.